**A Linked billing app that goes live immediately**

In the Claude Platform OAuth beta, some Linked billing apps are live the moment their developer publishes them, so any eligible customer can link right away. There is no wait for approval, because Anthropic doesn't review these apps. The reason is the developer's payment arrangement: the organization is invoiced by Anthropic for API usage and purchases no prepaid credits, which is called invoiced billing.